The accessibility-review skill in Anthropic's Design plugin (knowledge-work-plugins repository) adds three element-level tables to its Markdown audit report, covering color contrast, keyboard navigation and screen reader behavior. Their headers are:

```markdown
| Element | Foreground | Background | Ratio | Required | Pass? |
| Element | Tab Order | Enter/Space | Escape | Arrow Keys |
| Element | Announced As | Issue |
```

The report template closes with Priority Fixes, a ranked list that runs from a critical fix through a major fix to a minor one.